Claude for iOS can act through the device's system apps, including Messages, Mail, Calendar, Maps and Reminders, and it gives the best results when a request is specific. A good request states what is wanted and includes the relevant dates, times and locations, as in "Schedule a dentist appointment for next Friday at 10 AM." No special command syntax is needed, because Claude understands natural language and accepts conversational requests. Whatever Claude prepares should be reviewed before it is sent or saved.